**Q: Which error code comes back when an MCP server dislikes my webhook TTL? I want to catch it and retry with another value.**

There is nothing to catch. SEP-3415, the MCP Events Extension proposal created 2026-10-05, defines no rejection path for TTL (time to live) values on webhook subscriptions. When a server won't grant the lifetime you suggested in the `ttlMs` parameter of `events/subscribe`, it clamps the grant, up or down, and reports the result in the response's `refreshBefore` field. A clamped grant is not an error.

Build your refresh loop on the response and not on your request. Read the granted `refreshBefore`, then schedule the next `events/subscribe` call with the same subscription key ahead of that time. A timer based on your own `ttlMs` could fire after a shortened grant has already expired.